If a buyer's stated date conflicts with the session clock, the buyer's date prevails and the reply says that the time of day is not known; otherwise the field `decided_at` takes the current time and its zone. That field appears with `decided_by` in a brief summary table in the reply, while the complete record is saved. Besides who and when, it captures the bids that were on screen and the suppliers that had not responded. Claude for Manufacturing's supplier-quote-request skill calls it the selection record.